The `EnterWorktree` tool in Claude Code received a `path` parameter in version 2.1.105. With it, the tool can switch into an existing worktree (a separate git working directory) of the current repository. That release also improved cleanup of stale agent worktrees: those whose pull request was squash-merged are now removed, whereas they had previously been kept indefinitely.